OffDeal's internal eval, a benchmark of its agent Archie's accuracy, improved in two steps. "Just switching to the SDK moved our score on that eval from 25% to 60%," said Ori Eldarov, the investment bank's CEO and founder, referring to the Claude Agent SDK. Later improvements to MCP (Model Context Protocol) design and prompting pushed the score to 85%. Eldarov noted that the 60% is a composite score across complex qualitative and quantitative rubrics, not a simple pass/fail rate.